`asyncio.gather` runs all of an agent's tool calls from a single turn concurrently in the Claude Cookbook multi-agent latency notebook. Each call goes through the Python function `call_tool`, which returns a Messages API block of the form `{"type": "tool_result", "tool_use_id": block.id, "content": out}`. Messages waiting in the agent's inbox are then appended to the content of the last result, and the results are sent back as one user message.

```python
results = await asyncio.gather(
    *(call_tool(hub, clock, name, b, dispatch) for b in calls)
)
results[-1]["content"] += hub.drain(name)
messages.append({"role": "user", "content": list(results)})
```